**Comparing the direct Claude API with Claude Platform on AWS. On limits and fast mode, what carries over?**

The rate limits carry over: the standard Claude API rate limits, which cap how many requests an organization can make over a period of time, apply to Claude Platform on AWS as well. Billing and limit management do not work the same way there, so consult the guidance on rate limits and quotas for Claude Platform on AWS before assuming a procedure is identical. Fast mode doesn't carry over at all, because it is not available on Claude Platform on AWS. A design that depends on fast mode can't be deployed on that platform as it stands.